**I'm stuck setting up the Chat SDK research analyst from anthropics/claude-quickstarts. Is there a troubleshooting doc somewhere?**

Read `skill.md` in `managed-agents/chat-sdk`. For the Chat SDK × Claude Managed Agents quickstart, that file contains the setup walkthrough, the gotchas and the debugging notes. It also carries a discussion titled "getUser is the security boundary" and porting notes under "Two held streams, no webhooks". You can have Claude use it for you, since Claude reads `skill.md` and drives the whole setup when you run:

```bash
cd managed-agents/chat-sdk
claude "walk me through setting up the Chat SDK and Claude Managed Agents"
```